**When federation settings lose to another credential**

SDK or CLI code for Linked billing (beta, Claude API) is meant to authenticate through federation as the operator service account, the developer's own account that sends customer-billed requests. A leftover credential in the environment gets in the way, because an access token or an API key outranks federation, and either one alone is enough. Keep the access token to the place where cURL runs. In the SDK or CLI environment, clear both variables:

```bash
unset ANTHROPIC_API_KEY ANTHROPIC_AUTH_TOKEN
```